# Retrospective: three CloudFormation attempts to create one EFS bucket

**Background.** An infrastructure team set up customer-owned storage for Enterprise Frontier Safeguards (EFS, in beta) on Amazon S3. The Claude Console's **Connect storage** dialog supplies a setup file and a deploy command, and the Console lists the bucket as a storage destination.

**Attempt 1.** To fit a naming convention, the engineer renamed the stack in the command. The deploy stopped immediately with an error about `Fn::Select`. That error means the stack's name doesn't match `RoleDigest`, and nothing in the account had changed. The remedy was to run the dialog's command without edits. Had the engineer been updating a stack with another name, the right move would have been to leave that stack as it was and contact the Anthropic account team.

**Attempt 2.** The unedited command failed for a different reason. Two routes reveal the cause of such failures: the pair of read-only commands that the **Create in AWS** step displays under the deploy command, or the stack's **Events** tab in the AWS CloudFormation console. The **Events** tab showed that the bucket name was taken. A teammate proposed rerunning with `--debug`, and the team rejected it, because debug output can contain the AWS session token.

**Attempt 3.** The team deleted the failed stack and the storage destination, connected a new storage destination under a different bucket name, and deployed successfully.

**Changes adopted**

- Dialog commands are pasted verbatim.
- No setup command gets `--debug`.
- A failure whose reason stays unclear goes to the Anthropic account team with all of the output.
- A taken bucket name means removing both the failed stack and the storage destination before choosing another name.